**Q: What data does the S&P Global tear-sheet skill ask for when building an equity research tear sheet, and in what order?**

The skill, part of the S&P Global plugin in anthropics/financial-services, gives Claude a query plan to start from:

- Query 1: company profile and market data
- Query 2: historical financials
- Query 2b: segments, if available
- Query 3: valuation and consensus
- Query 4: the most recent earnings call
- Query 5: stock performance, covering 1 month, 3 month, 6 month, 1 year and YTD returns
- Query 6: peer comps (comparable companies), run only if the user provided comps and repeated for each one

These are starting queries. If the results come back incomplete, the skill tells Claude to break them into narrower follow-ups.